`CREATE` on the gateway's schema is the Postgres privilege to grant when the Claude apps gateway exits at boot with a Postgres permission error. That error means the database role the gateway connects as lacks DDL (data definition language) rights on its schema. One variant needs a second step: if the error text is `must be owner of table`, also make that role the owner of the gateway's tables.